**`tool_use_id` in a Claude API tool result block**

The `tool_use_id` field links a tool result block to the tool use block that it answers. A tool use block is Claude's request to run a tool, and each one must receive a corresponding result block. Set `tool_use_id` to the `id` of the request. In this Python example, `tool_request` is the tool use block and `tool_output` is what the tool returned:

```python
tool_result_block = {
    "type": "tool_result",
    "tool_use_id": tool_request.id,
    "content": json.dumps(tool_output),
    "is_error": False
}
```